**Q: If I never mention effort or speed when creating an agent on `claude-opus-5-6`, what values does Claude Managed Agents give it?**

The create response shows them. In Claude Managed Agents (beta, header `managed-agents-2026-04-01`), the API fills in defaults for any `model` fields you leave out and returns `model` as an object, even when you sent only a model ID string. Creating an agent with `model="claude-opus-5-6"` in the Python SDK returns this:

```json
"model": {
  "id": "claude-opus-5-6",
  "effort": { "type": "medium" },
  "speed": "standard"
}
```

So for `claude-opus-5-6`, effort comes back as `medium` and speed as `standard`. Notice that `effort` is returned as an object with a `type` key. To pick other values, send `model` as an object, such as `{"id": "claude-opus-5-6", "effort": "high"}`. Amazon Bedrock handles some agent setup differently.